**Testing a skill's content versus testing whether it gets used**

Two different questions can sit behind an effort to improve an agent's skill or instruction file against an eval. A developer may care only about the quality of the text, in which case the file belongs directly in the system prompt. Or the developer may also need to know that the model locates and applies the file, which calls for the app's real skill-discovery path. Neither choice is wrong, but the eval runner has to implement the chosen one, so `/claude-api hillclimb` confirms how the skill is delivered before iterating.